The iOS Reference Map is a reference file for the Zoom Video SDK on iOS. It belongs to the partner-built Zoom plugin for Claude, kept in the GitHub repository anthropics/knowledge-work-plugins. The file names four API areas to focus on. The first is session lifecycle together with context models. The second is delegate callbacks that cover participant and media state. The third is the audio, video and share helpers. The fourth is chat/command and advanced control surfaces.